A retired schoolteacher is planning a visit to Portugal in late autumn. She prefers quiet towns to crowded cities, and she wants a plan that reflects the season as well as her tastes. She already chats with Claude and would like to do the planning there.

TravExp fits this need. It is a plugin listed in the Claude marketplace at claude.com/marketplace/plugins/travexp, and it creates rich, interactive travel itineraries directly in Claude. According to its listing, those itineraries are tailored to three things: the user's preferences, the destination and the time of year. Her request touches all three, since she has a taste for quiet places, a country in mind and a season chosen.

To begin, she opens the TravExp listing and selects "Add to Claude." She can then plan the trip inside Claude.